An e-commerce support bot adds a friendly reminder, "Keep answers brief," to every message in which it returns order-lookup results to the model. That habit rarely caused trouble on Claude Opus 5.5. On Claude Opus 5.6, some conversations now fail with a 400 error.

The bot uses server tools alongside its own order-lookup function, a client tool whose output the application returns in `tool_result` blocks. Claude Opus 5.6 calls server and client tools together more often than Claude Opus 5.5 does. The reply to such a response must contain only `tool_result` blocks; anything else, including the reminder text, makes the Messages API request return a 400 error.

The fix belongs in the tool loop: when a response calls both kinds of tool, send back the `tool_result` blocks and nothing more.